**Reading soil sensors from a hosted agent**

A vineyard-monitoring service has a function that fetches moisture readings from its own database. The developer wants Claude's agent loop hosted for him, yet that function has to keep running on his servers.

Claude Managed Agents, in beta with header `managed-agents-2026-04-01`, covers this with custom tools. He declares the sensor lookup on the agent as a `{"type": "custom", ...}` tool, described with JSON Schema. Execution stays with his client, but the trigger changes. A Messages API loop inspects each response for `tool_use` blocks. In a Managed Agents session, the client watches the event stream, runs the function when an `agent.custom_tool_use` event arrives, and replies with `user.custom_tool_result`. Built-in tools need none of this handling, because they run automatically in the session sandbox.